Every Friday, a sales rep asks Claude to tidy his meeting notes, copies the answer, asks Claude to turn it into a follow-up email, and then pastes that into another iPhone app. He repeats the same sequence by hand each week.

The iOS Shortcuts app is the place to automate this, using the "Ask Claude" intent from Claude for iOS as a building block. The intent sends questions or tasks to Claude, and inside Shortcuts it appears as the "Ask Claude" action. Shortcuts can chain multiple "Ask Claude" actions together, combine Claude's capabilities with other apps and actions, create automated workflows, and process Claude's responses in various ways. The rep can chain one action for the notes with a second for the email.

This is available on iOS 18 and above, and "Ask Claude" messages count toward his overall usage limit.